After a merger, a karaoke booking company has to move its backend from Amazon's cloud to either Microsoft's or Google's. Its song request parser depends on Claude replying in a fixed JSON shape, and the lead developer fears landing somewhere that capability is less mature.

The capability is structured outputs, and its status is stable on each of these platforms:

- Claude API
- Claude Platform on AWS
- Amazon Bedrock
- Amazon Bedrock (bedrock-runtime)
- Microsoft Foundry
- Claude Models on Google Cloud (Anthropic managed)
- Claude Models on Google Cloud (Google managed)

The feature's status therefore doesn't separate the two destinations: Microsoft Foundry and both Google Cloud forms carry the same stable status as the Amazon options. The parser still has to call a model that supports structured outputs, such as `claude-sonnet-5-6`.